# Worked example: finding one day's activity by project with the Claude API

Suppose an analyst is asked how much activity each of an organization's projects had on one particular day. The request has two parts, a breakdown by project and a single day, and both match what the Claude API's Get Project Usage endpoint provides: per-project activity for a given day. The endpoint belongs to the organization analytics group, which is documented in the beta part of the API reference.

1. **Pick the method and path.** The call uses the HTTP method `GET`, and its path ends in `projects`, after the `organizations` and `analytics` segments:

   ```
   GET /v1/organizations/analytics/projects
   ```

2. **Settle on the day.** Because Get Project Usage reports on a given day, the analyst decides which date the question concerns before calling it.

3. **Plan for more than one page.** Results are paginated with cursors. A cursor marks a place in a list of results so that a later request can pick up from there. The analyst therefore treats the first response as possibly partial and follows the pagination to the end before reporting on every project.

The reference for this call is the "Projects" page on platform.claude.com, under the heading "Get Project Usage", which summarizes it in one line: "Get per-project activity for a given day, with cursor-based pagination."